`input` on an advisor call carries no arguments, ever. When the executor model invokes the advisor tool (Claude Messages API, beta), the `server_tool_use` block it emits has `input` set to `{}`, so the call can't deliver a question or a note to the advisor model. The server assembles the advisor's view from the transcript instead.

```json
{
  "type": "server_tool_use",
  "id": "srvtoolu_abc123",
  "name": "advisor",
  "input": {}
}
```